**Back at the shell prompt after changing the display**

After two hours of refactoring with Claude Code, Amara switched to the fullscreen display and landed at her shell prompt with this text:

```text
Claude Code couldn't restart. Your conversation is saved. Start Claude Code again and run /resume to pick it up.
```

Claude Code was restarting itself, as it does when `/tui` switches to or from fullscreen rendering. It couldn't start the new process, so it exited with status 1. Because the message says the conversation is saved, the conversation is on disk and Amara can continue where it stopped.

She runs `claude` again in her shell, enters `/resume` in the new session and selects the conversation from the session picker, the list of conversations to resume. If it isn't in the list, she widens the session picker.